**Did Anthropic ever put out a guide for people building a startup with Claude?**

Yes. On May 14, 2026, Anthropic published "The founder's playbook: Building an AI-native startup." It is a practical playbook that shows how founders are using AI at every stage of the startup journey. The material includes exercises, frameworks, and prompts for using Claude, Anthropic's AI. The article that introduces the playbook appeared on claude.com, is marked as a three-minute read, and lists Claude Cowork, Claude Platform, Claude Code, and the Claude apps as the products it relates to.